**`/workspace` and `/mnt/session` in the Vercel quickstart**

`/workspace` and `/mnt/session` are the two directories that the webhook function creates when a sandbox starts in the Vercel self-hosted sandbox quickstart (anthropics/claude-quickstarts). `/workspace` serves as the workdir, as it does in the other self-hosted sandbox variants. Both are plain directories and not persistent volumes. Vercel Sandbox has no volume API, so the working tree is gone once the sandbox stops.